**What's the shape of an MCP server entry for a Managed Agent in TypeScript? And which field takes the API key?**

The entry goes in the `mcp_servers` array of `client.beta.agents.create` and has a `type`, a `name` and a `url`. None of them takes a key: no authentication goes in this declaration. MCP credentials belong in a vault, which a session attaches through `vault_ids`.

```typescript
const agent = await client.beta.agents.create({
  name: "MCP Agent",
  model: "claude-opus-5-6",
  mcp_servers: [
    { type: "url", name: "my-tools", url: "https://my-mcp-server.example.com/sse" },
  ],
  tools: [{ type: "mcp_toolset", mcp_server_name: "my-tools" }],
});
```

The `mcp_toolset` entry gives the agent that server's tools. Agents are persistent, so make this call once during setup, store `agent.id`, and reuse it for every session.